# Worked example: delayed events versus skipped events in MCP Events

A client holds a webhook subscription to `incident.created` on a server that implements the MCP Events extension (SEP-3415, created 2026-10-05, Final). Traffic drops, and the client refreshes with `events/subscribe`. This server includes the optional `deliveryStatus` object, which the extension allows on refreshes of an existing subscription so that clients can spot delivery problems without another monitoring channel:

```jsonc
{
  "resultType": "complete",
  "id": "sub_a3f1c8e2b0d49f7e",
  "refreshBefore": "2026-02-19T17:00:00Z",
  "cursor": "cursor_xyz",
  "truncated": false,
  "deliveryStatus": {
    "active": true,
    "lastDeliveryAt": "2026-02-19T16:28:00Z",
    "lastError": null,
    "throttled": true,
    "retryAfterMs": 60000,
  },
}
```

Here `throttled: true` explains the drop: the server is limiting its outbound rate for this subscription, and deliveries are delayed rather than failing. Concluding that no incidents are occurring, or that the endpoint is broken, would be a mistake. The hint `retryAfterMs: 60000` suggests about a minute before normal delivery resumes. Both fields are advisory, and a server with no outbound rate limit never sends them.

Suppose the server's protective throttling later goes further and drops events altogether. The `throttled` and `retryAfterMs` fields do not report that. Skipped events are signaled as a gap, either through `truncated: true` or through a control message POSTed to the callback URL when the gap is detected between refreshes:

```json
{"type":"gap","cursor":"<fresh>"}
```

On receiving it, the client saves the new `cursor`, the opaque position it supplies when resuming, and reacts exactly as if it had seen `truncated: true`, meaning some events were skipped.

Against a server that omits `deliveryStatus` entirely, which is permitted, the first diagnosis is unavailable, while gap handling stays the same.